Five tools, named `list-teams`, `list-projects`, `deployment-logs`, `show-analytics` and `get-analytics`, make up the toolset of one Claude marketplace entry aimed at hosted MCP servers and MCP Apps. The entry that provides them is Alpic, which says users can manage projects, debug deployments and check analytics for anything of that kind they host with Alpic.ai.